Legacy ZDR is one of two zero data retention (ZDR) arrangements for which newer versions of Claude's web fetch tool are not eligible by default; EFS ZDR is the other. The exclusion begins at `web_fetch_20260209` and includes `web_fetch_20260309` and `web_fetch_20260318`. Its cause is dynamic filtering, in which Claude writes and runs code to keep only the relevant parts of a fetched webpage or PDF. Setting `"allowed_callers": ["direct"]` on the tool turns that filtering off. Web fetch as a whole is ZDR eligible, with restrictions for Covered Models.